**Q: When auto mode's safety check is unavailable, my TypeScript Agent SDK session just denies the call. Could it ask me instead?**

It can, with Agent SDK v0.3.339 or later. Set `askWhenAutoModeCannotCheck: true` in the `query()` options (the default is `false`). Tool calls then go to your `canUseTool` permission callback instead of being denied when auto mode's safety check isn't available.

Turn it on only when a person answers that callback, because a call you allow runs unchecked.

Some denials remain even with the option set. Claude Code still denies some calls itself, such as when the check times out. And if the session loads any custom auto mode block rule, Claude Code denies all of these calls.